A biotech research director has three candidate programs and budget for one. One of them depends on a method that barely works today, and she is tempted to discard it outright.

Two principles from the risk assessment skill in Anthropic's bio-research plugin apply. "Risk Can Change" advises that technical assumptions may improve as methods advance, and that this should be built into planning. The skill separates these technical-capability assumptions, which can change during a project, from assumptions about biological reality, which won't. "Compare Risk Profiles" advises evaluating multiple projects in parallel, because comparing their risk profiles leads to better choices.

So the director assesses all three programs side by side, marks each assumption as biological or technical, and plans for the possibility that the shaky method improves rather than treating its current state as fixed.